**Finding amount, currency and spend to date on an increase request**

Code that looks for `amount`, `currency` or `period_to_date_spend` in the Claude API's example response for a retrieved spend limit increase request has to go one level down from the top. The same nested object also holds `spend_limit_id`, `auto_raise`, `scope` and `source`, plus its own `actor` and `period`, two names that the top level uses as well. In the Get Spend Limit Increase Request example, the object grouping these nine fields is `spend_summary`.